# Troubleshooting: plugin settings missing or different in Claude Organization settings

These entries apply to Claude Team and Enterprise organizations that manage plugins for claude.ai and Cowork.

**I'm an Admin, but I can't find the plugin settings.**
The role labeled **Admin** in the members list doesn't include them. On Team and Enterprise, Owners and Primary Owners manage plugins. On Enterprise, a custom role also opens these settings if it includes viewing or managing the organization's libraries. That permission is the **Libraries** row in the roles editor at **Organization settings > Roles**.

**The settings open, but I can't add a plugin or change availability.**
Your Enterprise custom role probably only views libraries. Such a role shows the settings without the **Add** menu or **Add plugins** button and without the availability settings.

**There's no Inventory tab.**
**Organization settings** comes in three layouts, and you can identify yours by what it lists:

* A **Plugins & skills** page has tabs such as **Inventory**, **Marketplaces**, **Requests** and **Policy**.
* A **Library** group has separate pages such as **Plugins**, **Marketplaces**, **Requests** and **Policy**. Its **Plugins** page lists what the **Inventory** tab lists.
* A **Skills** page beside **Plugins** and **Marketplaces** pages is an earlier layout, and its pages and controls can differ from the other two.

**The Organization skills tab isn't there.**
That tab holds skills your organization uploaded that haven't moved into the **Inventory** tab yet. It appears only while your organization has some.

**The table shows Version where I expected Security scan.**
The **Security scan** column appears when the **Skill and plugin security scanning** switch on the **Policy** tab is on. With scanning off, the column is **Version**.